**The two parts of the Desktop Steward plugin, compared**

The Claude marketplace page for the Desktop Steward plugin shows two entries under "What's included." Their names differ only in capitalization and punctuation, which makes them easy to confuse. Both belong to a plugin whose purpose is to let Claude handle a user's files by way of the Desktop Steward app, a free app on the user's computer.

| | Desktop Steward | desktop-steward |
|---|---|---|
| How the name is written | Two capitalized words, the same as the plugin and the app | Lowercase, joined by a hyphen |
| What it is | A connector, the part that links to an outside address | A component for working with files and paperwork |
| What the listing says about it | "Connects to relay.desktopsteward.com" | "Work with files and paperwork on the user's computer through Desktop Steward." |

The first entry is described by its destination alone. The address given for the Desktop Steward connector is relay.desktopsteward.com.

The second entry is described by its job and by the occasions for using it. After stating its purpose, the desktop-steward description says to use it when the user asks for certain tasks. The ones it names include tidying or sorting a folder, finding duplicate photos, freeing disk space and finding documents by topic. These are examples and do not make up the full list, since the description as displayed on the marketplace page breaks off after the words "fill in…".